**Audit notes: three findings in a draft IAM plan for a scheduled agent**

A team on Claude Platform on AWS submitted a plan for a Claude Managed Agents scheduled deployment, the beta feature that starts agent sessions on a cron schedule. Every run on that platform creates its session as an IAM role in the team's AWS account, so the review focused on that role.

**Finding 1: "We will attach the role later in the Claude Console."** This cannot be done. The role goes into `execution_identity` when the agent is created, and the Console cannot set it:

```json
{"type": "aws_role", "role_arn": "arn:aws:iam::123456789012:role/example-role"}
```

If the team creates the agent without the field, creating a deployment for it returns a 400 error, and the team must create another agent that includes a role.

**Finding 2: "The role lives in our shared tooling account."** The role must be in the same AWS account, so a role from a separate account does not qualify.

**Finding 3: "A managed policy covers the engineer's access."** The IAM principal that sets the role on the agent needs `iam:PassRole` on that role, and no managed policy grants it.

**Items that passed.** The draft trust policy lets `aws-external-anthropic.amazonaws.com` call both `sts:AssumeRole` and `sts:SetSourceIdentity`. The draft role permissions allow all three required actions: `aws-external-anthropic:CreateSession`, `sts:GetWebIdentityToken` and `sts:TagGetWebIdentityToken`.

**Required revisions.** Define the role in the same account, grant the engineer `iam:PassRole` on it, and supply `execution_identity` in the request that creates the agent.